**Q: My understanding is that if Claude builds a custom app through the Fibery plugin, the data remains in Fibery. Have I got that right?**

Yes, that matches what the plugin's Claude marketplace listing says: "Your data stays in Fibery, with its permissions and history intact." The listing presents custom apps as the option for when Fibery's views aren't enough. In that case you can ask Claude to build an app on top of your Fibery data. Two examples are given, a step-by-step intake form and a dashboard (in the listing's words, "a dashboard your CEO actually reads").